The `removed` block is the Terraform construct to write when a Claude Tag channel or Bundle target (the attachment of a Bundle to a channel or workspace) should leave Terraform's control but stay in place. The channel isn't removed from Claude Tag, and the Bundle isn't detached. `terraform state rm` achieves the same result if the order is right: run the command first, and delete the resource block only after that. The channel resource's `deletion_protection` argument blocks neither method. This applies to the Claude Tag API beta, which only Claude Enterprise organizations can use.